**Q: We're a tiny team, so we mapped the group pattern `*` to `admin` and sign in with Google. Will that carry over from self-hosted Claude Managed Agents 0.17.0?**

It won't, for two reasons. Release 0.20.0 doesn't start when everyone gets `admin`, whether through a group pattern like `*` or through `default_role`. Grant `admin` to named groups only. Warn the people who move to a lower role, because those callers see only what they created.

Google is also an issuer that other organizations share, as is GitHub Actions. With a shared issuer, limit who gets a role. Otherwise the server might not start, or strangers might be able to sign in. Both changes apply to upgrades from 0.17.0 or earlier.